An agent with both web tools off and the `auto` permission policy needs just one element in its `tools` array. In Claude Managed Agents (beta `managed-agents-2026-04-01`), that part of the `POST /v1/agents` body reads:

```json
"tools": [
  {"type": "agent_toolset_20260401",
   "default_config": {"permission_policy": {"type": "auto"}},
   "configs": [{"name": "web_fetch", "enabled": false}, {"name": "web_search", "enabled": false}]}
]
```

The element is the `agent_toolset_20260401` toolset. The policy lives in `default_config`, and the two per-tool switches live in `configs`. Because `auto` can pause a call for approval, an unwatched run answers `deny`; approving all paused calls with `allow` is never correct.